**`setSpokenLanguage` and `setTranslationLanguage`**

`setSpokenLanguage(language)` and `setTranslationLanguage(language)` are the live transcription helper methods that the partner-built Zoom plugin's Windows Video SDK example uses to set languages. Each takes an `ILiveTranscriptionLanguage*`. On success, the example, which lives in Anthropic's knowledge-work-plugins repository, prints the language's name using `getLTTLanguageName()`.

```cpp
ZoomVideoSDKErrors err = m_helper->setSpokenLanguage(language);
if (err == ZoomVideoSDKErrors_Success) {
    std::wcout << L"Spoken language set to: " 
               << language->getLTTLanguageName() << std::endl;
    return true;
}
```